**Q: Seeing `(value unserializable)` in a Claude Code approval prompt on my channel. Did my server corrupt the payload?**

Your server didn't cause it; Claude Code put that marker there. When relaying a tool-approval prompt to a channel server, Claude Code v2.1.234 or later substitutes `(value unserializable)` for any `input_preview` field value it can't serialize safely, such as a circular structure or an extremely large array. The `input_preview` field is the JSON-shaped display text of the tool's arguments, keyed per top-level field. Your server still receives the affected field's key, and the preview's other fields are unchanged.

Channels are a research preview feature of Claude Code, and Team and Enterprise organizations must explicitly enable them.